**Narrowing user activity to members, groups or a project**

A Claude Enterprise organization that wants activity for only some people, some RBAC (role-based access control) groups or a chat project sends `dimension:value` pairs using `user_id`, `rbac_group_id` or `project_id`. Two values of the same dimension match either one, and values of different dimensions must all match. The cap is 100 pairs, and naming another dimension produces a 400. In the Claude API these pairs go in the repeatable `filter[]` query parameter of List User Activity. This request selects either of two users:

```http
GET /v1/organizations/analytics/users?filter[]=user_id:{id1}&filter[]=user_id:{id2}
```